**Memory tool helpers by SDK**

`BetaAbstractMemoryTool`, `betaMemoryTool` and `BetaMemoryToolHandler` are the SDK helpers for the Claude API memory tool, which gives Claude files that persist across conversations. Python and C# developers subclass `BetaAbstractMemoryTool`. TypeScript developers use `betaMemoryTool`, and Java developers implement `BetaMemoryToolHandler`. Each helper takes care of the tool interface and the tool-use loop while you supply the storage, which can be files on disk, a database, cloud storage or encrypted files. The helpers sit in each SDK's beta namespace.